# Worked example: one suggestion from the skill-creator Post-hoc Analyzer

After a blind comparison between two skills' outputs, the Post-hoc Analyzer of the skill-creator plugin (`agents/analyzer.md` in `anthropics/claude-plugins-official`) writes suggestions for improving the skill that lost. This entry comes from the sample output in that file:

```json
{
  "priority": "high",
  "category": "instructions",
  "suggestion": "Replace 'process the document appropriately' with explicit steps: 1) Extract text, 2) Identify sections, 3) Format per template",
  "expected_impact": "Would eliminate ambiguity that caused inconsistent behavior"
}
```

**The wording.** The entry quotes the vague phrase from the skill. The analyzer's guidelines ask Claude to be specific in this way, quoting skills and transcripts instead of merely saying "instructions were unclear". The entry also names the replacement steps, which meets the guideline that suggestions be concrete changes and not vague advice. Its target is the skill's text, because the stated goal is to improve the losing skill, not to critique the agent that ran it.

**The category.** A rewrite of the skill's prose falls under `instructions`. Five other categories exist: `tools` covers scripts, templates or utilities to add or modify, `examples` covers example inputs and outputs to include, `error_handling` covers guidance for handling failures, `structure` covers reorganization of skill content, and `references` covers external docs or resources to add.

**The priority.** The value `high` marks a change that would likely alter the outcome of this comparison. Had the change improved quality without necessarily flipping the win or loss, `medium` would apply. A nice-to-have with only marginal benefit would be rated `low`.